Two colleagues on Macs compare notes. Lena, who uses Ghostty, holds `Cmd` and clicks a file path in Claude Code, and the file appears next to the chat. Ravi does the same in the VS Code integrated terminal and gets a different result.

Both run Claude Code's fullscreen rendering, a research preview, and the terminal accounts for the difference. On macOS in Ghostty or Warp, `Cmd`-clicking a file path opens it beside the conversation whenever Claude Code can show it there. Viewing a file beside the conversation requires v2.1.335 or later, a git repository, and a terminal at least 110 columns wide.

In the VS Code integrated terminal and similar xterm.js-based terminals, Claude Code defers to the terminal's own link handler. Ravi uses the same modifier-click gesture, but VS Code's terminal handles it.